Most of a bakery franchise's social media captions import cleanly, but the PHP loop breaks on a few entries. The developer had sent all the caption requests to Claude together and assumed that every item in the output would contain a reply.

In the Message Batches API, each request has its own outcome, and success is only one of four. The Claude PHP SDK exposes it as `$entry->result->type`, which is `'succeeded'`, `'errored'`, `'canceled'` or `'expired'`. The loop should test for `'succeeded'` before touching `$entry->result->message`:

```php
foreach ($client->messages->batches->resultsStream($batch->id) as $entry) {
    if ($entry->result->type === 'succeeded') {
        $captions[$entry->customID] = $entry->result->message;
    } else {
        $missing[$entry->customID] = $entry->result->type;
    }
}
```

The `$missing` array records which requests produced no caption and which of the other three outcomes each one had, keyed by the ID that was set on the request.